`overloaded_error` is the `error.type` on four separate 503 responses from the Compliance API local session endpoints, which serve sessions that run on users' machines. The four bodies report an unavailable local-sessions index, unavailable captured content, retention overrides that cannot be evaluated, and session tags that can't be read. The type alone does not reveal which condition occurred, so a client has to inspect `error.message`. This departs from the usual Compliance API advice to match on status code and type, and messages might be reworded over time.